**Reporting progress before an MCP result arrives**

A Model Context Protocol (MCP) server may want to send updates while it is still working on a client's request. Streamable HTTP (revision 2026-07-28) permits this: notifications like `notifications/progress` and `notifications/message` can precede the final JSON-RPC response. Two rules apply. The notifications MUST concern the originating request, and sending the final response SHOULD end the stream. The channel that carries all of this is the request's Server-Sent Events (SSE) response stream.